A chief of staff keeps sending her CEO links to tables and boards, and he never opens them. What he would read is a purpose-built dashboard. She also wants it built on the records the company already keeps.

Her company works in Fibery, a modular work platform, and the Fibery plugin for Claude has an answer for cases where Fibery's views aren't enough. According to the plugin's listing in the Claude marketplace, Claude can build a custom app on the user's Fibery data. The listing gives two examples: a step-by-step intake form and "a dashboard your CEO actually reads." She gets one by asking Claude for an app. The listing also states that the data stays in Fibery, with its permissions and history intact.